A backend developer budgeting a support tool had read that some Claude subscribers can spend half their weekly limit on Fable models at no extra cost, and she penciled in the same allowance for her app's calls. That allowance belongs to Max, Ultra, and premium seats on Team and seat-based Enterprise plans. On the Claude API, access to Claude Fable 5.2, Fable 5.1, and Fable 5 is billed at standard API rates.

The same billing applies to organizations on usage-based Enterprise plans, where Fable access is also charged at standard API rates. For her estimate, she should take the current figure for the specific Fable model from Anthropic's API pricing page, which lists prices per model.